**Three removal targets newly flagged by Claude Code**

A backslash-only target, a variable derived from the working directory, and a shell variable followed by a top-level directory name are three removal targets that Claude Code started to flag in version 2.1.281. They were added on top of the cases already being caught. The check that was extended to recognize them is the dangerous-rm check.